**Briefing: Claude Opus 4.7 for computer use, as of May 13, 2026**

Anthropic's article "Best practices for computer and browser use with Claude" gives separate figures and advice for Claude Opus 4.7 wherever it differs from the Claude 4.6 family.

*Image budget.* Opus 4.7 accepts larger screenshots: up to 2576 pixels on the long edge and 3.75 megapixels in total. The article's sample Python sets its limit constants to the 4.6 family's values, `MAX_LONG_EDGE = 1568` and `MAX_PIXELS = 1_150_000` (1.15 megapixels), with comments giving the Opus 4.7 figures, so the two numbers need changing when the code targets the newer model.

*Effort scale.* Thinking depth is set by an effort level. Opus 4.7 has xhigh in addition to low, medium, high and max. Deeper thinking means more reasoning for each action, along with more output tokens, more latency and more cost.

*Test results.* On the OSWorld Verified benchmark, Anthropic found Opus 4.7 ahead of all 4.6 family models at equivalent token usage and effort. At low effort it scored similarly to Claude Sonnet 4.6 at max, using about a tenth of the tokens per task. Its low, medium and high levels used about as many tokens as Claude Opus 4.6 and raised the OSWorld score. In end-to-end UI automation tests spanning desktop applications, browsers and multi-application workflows, max gave the best score and used more tokens, while high got close to the top success rate on roughly half of max's output tokens.

*Recommended settings.* Anthropic advised high as the default for most use cases. It reserved max for highly challenging tasks that have to be right on the first attempt. For high-throughput or cost-sensitive work it advised low, which uses fewer tokens and delivers quality between the high and max settings of Opus 4.6.